Renaming isn't an option when a Claude model was deployed in Microsoft Foundry under a name of the organization's choosing, since deployment names are fixed. Claude for Outlook skips that deployment on a Foundry direct connection, even when `available_models` in the manifest or bootstrap response names it. The way forward is a second deployment of a model that Outlook supports, this time keeping the default deployment name, for example `claude-sonnet-5`.